**Plain `WebFetch` rules and the Artifact tool**

A plain `WebFetch` deny or ask permission rule, meaning one with no domain attached, stopped covering Artifact tool reads and updates in Claude Code 2.1.268 (September 10, 2026). From that version, blocking or gating those operations required one of two rules:

```
Artifact
WebFetch(domain:claude.ai)
```

The change applied to both deny rules and ask rules.